**Live text in a Go chatbot that also calls functions**

*Hello! My Go support bot shows Claude's reply as it's written, which users love. Now it needs to look up orders through a function too. I'm dreading piecing messages together and dispatching the calls by hand. Is that unavoidable?*

No, the Claude API Go SDK can take that work over. Use the streaming tool runner, `client.Beta.Messages.NewToolRunnerStreaming`, which is in beta. It assembles each message from the stream and executes the tool calls in that message, while you still receive the events and can display text as it arrives.

```go
runner := client.Beta.Messages.NewToolRunnerStreaming(tools, anthropic.BetaToolRunnerParams{
    BetaMessageNewParams: params,
    MaxIterations:        5,
})
```

Here `tools` is a `[]anthropic.BetaTool` holding your order lookup, and `params` is a `BetaMessageNewParams`. Events come from `runner.AllStreaming(ctx)`.